**Worked example: a purchase, a correction and a report in AGRI**

This example follows one illustrative session with agri-mcp.tcit.cl, a connector in the Claude marketplace through which Claude works directly in a user's environment on AGRI, a cloud farm-management platform. Of the areas it manages (labor tasks, harvest, irrigation, inventory, purchasing and cost reports), the session touches the last three.

**Checking stock.** A farm administrator asks how much of a product is on hand. Claude checks the stock in AGRI. Had the recorded figure needed changing, Claude could also have adjusted the inventory.

**Buying.** Stock is low, so the administrator has Claude raise a purchase order and then authorize it. Invoices can be raised and authorized through the connector as well.

**Receiving and using the goods.** On delivery, Claude issues a goods receipt. When the product is used, it issues a consumption slip.

**Undoing an error.** The administrator notices that one receipt was entered twice. The listed delete tools include `agri_delete_goods_receipts`, together with `agri_delete_goods_issues`, `agri_delete_application_orders` and `agri_delete_harvest_tags`. Delete tools are marked destructive so that Claude asks first, and the administrator confirms the removal.

**Reading the result.** To finish, the administrator asks, "what did this paddock cost per kilo this season?" Claude runs the cost per kilo report, which draws on live data instead of an export. The other operational reports available through the connector are salary, product consumption, phytosanitary, cash flow and paddock performance.